`claude-sonnet-5-6` is a complete model ID as it stands. It is an alias, the undated name of Claude Sonnet 5.6, and no dated full ID is listed for that model. The same is true of `claude-opus-5-6`, `claude-haiku-5-5` and, in total, 17 of the 18 current Claude models, with Claude Haiku 4.5 as the exception. Do not add a date suffix to any of these aliases, since a guessed or constructed ID causes Claude API errors.

```python
m = client.models.retrieve("claude-sonnet-5-6")  # Python SDK
```